**Why a chosen Auto mode classifier model may not take effect**

In Claude Desktop on 3P, a model picked for the Auto mode safety check stays inactive when it is missing from the organization's model lists. Where `inferenceModels` is set, the ID has to appear in it, and also in every permission policy that sets the model list. The example below makes Claude Sonnet 4.6 the classifier model, so `claude-sonnet-4-6` shows up twice; your provider's IDs go in place of these:

```json
{
  "inferenceModels": ["claude-sonnet-5", "claude-sonnet-4-6"],
  "autoModeClassifierModel": "claude-sonnet-4-6"
}
```

The second key, `autoModeClassifierModel`, is the one that makes the selection.